A receiving inspector finds undersized threads on purchased fittings. Some are on his bench, and he fears that others have already shipped inside finished valves. He needs the problem written up and every suspect piece accounted for.

That is step 1 of the `supplier-escape-to-alternate-source` chain in the Claude for Manufacturing plugin, which starts when a nonconformance is traced to purchased material. The `ncr-writeup` skill handles this step. It writes the nonconformance against its requirement, scopes the suspect quantity, and places every part across the five containment locations. If containment finds parts at or past a customer, the escape notification is drafted automatically against its contractual clock. The condition matters: the draft depends on parts being found at or past a customer. The inspector can start the step from his notes, an inspection export or a customer complaint.